**Calls that keep failing until the agent's next non-refusing response**

When scripts on the primary thread can't make new calls, no event marks the failures, and calls stop failing only after a certain kind of agent response, the stop was a refusal. This holds for Claude Managed Agents (beta) sessions with async tools. The response that lifts the block is one that isn't itself a refusal. You can send a message in this state without ending open scripts, and the agent doesn't have to wait for them to end before reading it.